A developer writing validation helpers for her team's agent wants to know where the dictionaries that their tools return are formally defined, since so far she has been copying shapes from coworkers' code. The team uses custom tools in the Claude Agent SDK, in both Python and TypeScript. The content block shapes that those handlers return, such as image blocks (`type`, `data`, `mimeType`) and resource blocks (`type` plus a nested `resource` object), come from the `CallToolResult` type in MCP. The full definition is in the MCP specification at https://modelcontextprotocol.io/specification/2025-06-18/server/tools#tool-result.

She should also account for how each SDK language treats certain blocks. The Python SDK drops audio blocks and binary resources from the tool result and logs a warning, whereas the TypeScript SDK supports binary resources and saves audio blocks to disk, giving Claude the saved file path as text.